**No Auto mode tab in the desktop app**

*A teammate told me to run `/permissions` and use the Auto mode tab, but in the desktop app I can't find it. I work over SSH some days and in WSL on others. What do I do?*

Your teammate is describing the Claude Code CLI. In the desktop app, `/permissions` has no **Auto mode** tab, so you edit the settings file directly. The `autoMode` block in `~/.claude/settings.json` holds the configuration for the classifier that reviews tool calls in auto mode.

Pick the file by where the session runs. For a local session, it's the one on your own machine. For an SSH session, edit it on the machine you connect to. For a WSL session, edit it inside the WSL distribution that runs the session.